**Keep or prune: what should my client do with messages older than a `compaction` block? Some of our tools run asynchronously.**

For your setup, keep them. In threshold compaction (beta `compact-2026-01-12` on the Claude Messages API), the `compaction` block holds a summary of earlier context, and the API ignores every content block before it. That normally leaves two choices: send the full original list and let the API remove the compacted content, or drop those messages yourself and send only the `compaction` block onward. Async tools narrow the choice, because a tool call can still be running at the point where the block appears. Only keeping the original messages is always safe in that case. Keep them also when the block's `content` is `null`, since nothing was compacted.